**Q: I'm creating a Claude Console organization and there's no box for my VAT number anywhere. A colleague in another country said she had one. What am I missing?**

Two things control whether that field shows up during Claude Console sign-up. First is order: the tax or VAT ID field only appears after you have entered your address information, so fill in the address before looking for it. Second is location: the field is displayed only when the address you entered is eligible for tax purposes. Your colleague's address qualified, which is why she saw it. If you have entered your address and the field still isn't there, the option isn't being offered for that address at sign-up.